Revalidata Contracts, a contract deadline reader in the Claude plugin marketplace, names seven kinds of document that it reads. According to its listing, these are leases, mortgages, insurance policies, HOA (homeowners association) documents, purchase agreements, construction contracts and loan modifications. From such documents it lists the deadlines and critical dates that it finds, though the listing says that it can miss some.